**Total beginner, account opened this morning. Will my Claude API organization land on the Start tier by default?**

Not necessarily. Anthropic places organizations on a usage tier, the level that defines their limits, automatically, using two inputs: usage history and account standing. A brand-new organization has little history, so it may begin in the Evaluation tier, whose limits are below the standard published ones. The same can happen to any organization with limited usage history.

The placement isn't permanent. Organizations can move to a higher tier over time as they use the Claude API. To see where yours landed, open the Rate limits page in the Claude Console (`platform.claude.com/spending/rate-limits`); on Claude Platform on AWS and Claude Models on Google Cloud (Anthropic managed), it shows **Custom tier** for everyone.